**Getting scroll acceleration back in Claude Code fullscreen**

Fullscreen scrolling in Claude Code lost its acceleration by default in Terminal.app, Ghostty and Rex on December 17, 2026, when version 2.1.352 switched the default to off for those terminals. Anyone who prefers the accelerated behavior can turn it on again by giving the value `true` to `wheelScrollAccelerationEnabled`.

```json
"wheelScrollAccelerationEnabled": true
```